**tres-tx-story: footer route card**

The tres-tx-story skill, included in the TRES Finance plugin for Claude Code, ends its transaction widget with a footer route card. The card holds a yellow badge naming the function, the words "via ContractName", tags for the protocols and an "Explain X ↗" button.

```
[function() badge]  via ContractName  · [protocol tag] [protocol tag]  [Explain X ↗ button]
```

Pressing the button calls `sendPrompt('How does [ContractName/protocol] work?')`, where the bracketed part stands for the contract or protocol name.